Every few days, Ingrid copies usage numbers into a spreadsheet to make sure the models that rate her company's pull requests don't overspend before the month ends. She would rather set one ceiling and stop watching.

Claude Approvals, a public beta for Team and Enterprise organizations, supports that. Its classifiers answer questions about a pull request, and a run that calls a model is billed to the organization's usage credits. To cap the month, set a spend limit for classifier runs at **Organization settings > Usage** (https://claude.ai/admin-settings/usage).

Setting the limit takes an Owner role, so if Ingrid doesn't hold that role, she has to ask someone who does. The monthly limit is separate from the `budget` key in a custom classifier's `def.yml`, which caps one run at a time.